# Diagnosing a rewrite: reading one agent's usage log

An agent built on the Claude Messages API uses prompt caching with a single `cache_control` breakpoint that moves forward with the conversation. Two consecutive turns logged these illustrative values:

| Turn | `cache_read_input_tokens` | `cache_creation_input_tokens` | `input_tokens` | Total |
|---|---|---|---|---|
| 7 | 60,000 | 1,500 | 20 | 61,520 |
| 8 | 0 | 63,000 | 20 | 63,020 |

The total is the sum of tokens read from cache, tokens newly written to cache and uncached tokens after the last breakpoint. Because `input_tokens` counts only that last portion, it looks the same in both rows and hides the problem. Turn 8 rewrote the whole prefix. Three checks narrow down the cause.

**Did turn 8 start too late?** Compare start times, not finish times. The lifetime runs from the beginning of the request that wrote or read the entry, so generation time is spent from it. If turn 7 generated for 3 minutes, a 5-minute lifetime left a 2-minute window. When long responses make this likely, switch to the 1-hour cache lifetime.

**Did the reasoning settings change?** The thinking configuration is rendered into the prompt. A switch of thinking mode, or a new budget in extended mode, invalidates cached message prefixes and can take cached system prompts and tools with them. Check `output_config.effort` too, since a new value can do the same.

**Did the turn add many blocks?** When the breakpoint lands 20 or more blocks past the last cache write, the prior entry falls outside the lookback window. This is one of the cases that needs an additional breakpoint. The others are sections that update at different rates and explicit cost control.